Token counts for a Claude for M365 model call are reported in two places on its `agent.stream` span. The attributes `input_tokens`, `output_tokens`, `cache_read_tokens` and `cache_creation_tokens` hold them directly. A completed call also gets one event per nonzero token type, where `token_usage.type` is `input`, `output`, `cacheRead` or `cacheCreation`, `token_usage.token_count` is the amount and `token_usage.model` is the model. Those event attributes are stripped for OpenTelemetry collectors limited to some content categories, so such collectors should read the span attributes. The event is named `office_agent.token.usage`.